An aquarium-maintenance company's agent remembers each tank's history between visits and also starts by itself to draft the week's service plan. The team is writing a checklist for moving it from hosted Claude Managed Agents to a self-hosted server.

Two items belong on that list. The remembered history sits in memory stores, and on a self-hosted server your own workers sync them. Prepare the workers as you would for memory stores in self-hosted sandboxes. The server also starts empty, so the memory stores have to be created again.

The automatic weekly start is a scheduled deployment. On a self-hosted server, scheduled deployments have extra limits on what they can use, and runs can be late or skipped. Check both points before technicians depend on the plan arriving on time.